An esports league has a tournament server on its private network exposing bracket, roster and match-result tools over Model Context Protocol (MCP). The developer is sketching a generic adapter class that would make those tools callable by the process answering a Claude agent.

The Anthropic SDK already ships that adapter. Its client-side MCP helpers convert a server's tools into the runnable tools accepted by a self-hosted sandbox worker in Claude Managed Agents (beta). The helper is `async_mcp_tool()` in Python, `mcpTools()` in TypeScript and `mcp.NewBetaTools()` in Go.

In Python, with `mcp_session` as an open MCP session:

```python
from anthropic.lib.tools.mcp import async_mcp_tool

listed = await mcp_session.list_tools()
mcp_tools = [async_mcp_tool(tool, mcp_session) for tool in listed.tools]
```

The helpers do not stand alone: an MCP SDK has to be installed alongside the Anthropic SDK, for example with `pip install "anthropic[mcp]" "mcp>=1.24"`.